Three people on a school-timetabling product look at the same Claude API data in different ways: one browses it, one pastes it into YAML notes, and one feeds it to a script. The Anthropic CLI (`ant`) serves all three through its global `--format` flag, which accepts seven values: `auto`, `json`, `jsonl`, `yaml`, `pretty`, `raw` and `explore`. The default is `auto`, which gives indented JSON, and `explore` is an interactive TUI (a text interface in the terminal).

```sh
ant models list --format explore
ant beta:agents retrieve --agent-id agent_01... --format yaml
ant beta:agents list --format jsonl
```

Two cautions apply. At a terminal with no `--format`, list and retrieve commands open `explore`. Scripts should read lists and streams as `jsonl`, because their `yaml` form changes in `ant` 2.17.0.